**Q: Our Linux team wraps ssh in a shell script that redirects stderr to a log file to keep things tidy. Can Claude Desktop use that wrapper as is?**

A: Not reliably, because the redirection breaks some sign-ins. On macOS and Linux with Claude Desktop 4.16336.0 or later, a wrapper script for `ssh` must leave `ssh`'s standard error untouched. If the script interferes with it, sign-ins that need a prompt fail in SSH remote sessions. The rule covers both ways that Claude Desktop can pick up a wrapper: the script sits first on the user's `PATH`, or an administrator names it in the `sshClientPath` setting. Remove the stderr redirection from the script before Claude Desktop uses it.